**Q: Our shared ingress rewrites paths, buffers, caches, and retries requests. Is any of that a problem in front of a self-hosted Claude Managed Agents server on Kubernetes?**

All four behaviors need attention. A TLS-terminating load balancer or ingress in front of the `cma-server` Service, which exposes the servers, has to follow these rules:

* **Paths and headers:** Forward both exactly as the client sent them, so path rewriting has to go.
* **Buffering:** Pass responses through unbuffered.
* **Caching:** Never cache any response.
* **Retries:** Never resend a `POST` that a server has already accepted.

Change your shared defaults for this route to match, and do so before clients outside the cluster start connecting.